arfiti-erp is a skill in the Arfiti plugin for Claude. It operates the Arfiti ERP (enterprise resource planning system) through the system's MCP connector, which connects to mcp.arfiti.com. According to the plugin's marketplace listing, the skill posts transactions and manages customers, vendors, employees, banking, payroll, expenses, fixed assets, budgets, projects, tax and period close.